**Q: I've been looking through finance plugins for Claude, and I'm curious whether Era Context has tools for remembering or forgetting things. What does it list there?**

Those tools sit in Era Context's knowledge group, the eight tools whose names start with the prefix `knowledge`. Era Context is a personal finance plugin in the Claude marketplace. Three of the names refer to memory: `knowledge__remember`, `knowledge__forget` and `knowledge__recall_history`. Another three refer to questions: `knowledge__get_pending_questions`, `knowledge__defer_question` and `knowledge__show_question_ui`. The remaining two are `knowledge__get_financial_context_and_overview` and `knowledge__confirm_or_reject_inference`. With eight of the plugin's 24 tools, knowledge is its largest group.